**Example of a final RAG prompt for Claude**

The example final prompt for retrieval-augmented generation (RAG) in Claude Academy's "Building with the Claude API" course has three parts. An instruction comes first, the question follows inside `<user_question>` tags, and the retrieved text chunk sits inside `<report>` tags.

```
Answer the user's question about the financial document.

<user_question>
How many bugs did engineers fix this year?
</user_question>

<report>
## Section 2: Software Engineering
This division dedicated significant effort to studying various infection vectors in our distributed systems
</report>
```